Tomás edits a newsletter about urban gardening, and each week he wonders which topics people on X (Twitter) are actually discussing. Scrolling by hand eats his mornings, and he wants an analysis of the conversation before he picks his subjects.

The x-insights skill is built for this kind of question. It belongs to X Content Intelligence, a plugin in the Claude marketplace that is powered by Apify, and it scrapes and analyzes X content for insights. The plugin's other skill, x-content-generator, handles writing, while x-insights handles the reading and analysis.

The description of x-insights names requests it is meant for, among them "scrape X", "analyze tweets", "scan my X feed", "get X insights" and "what's trending on X". After adding X Content Intelligence to Claude, Tomás could ask "what's trending on X" among gardeners, or "scan my X feed" to get insights from his own timeline.